**Aren't `ANTHROPIC_MODEL` and `ANTHROPIC_DEFAULT_MODEL` basically the same thing?**

No. In Claude Code they differ in how they treat a choice you save with the `/model` command, which writes the `model` field in your user settings.

With `ANTHROPIC_DEFAULT_MODEL` (v2.1.236 or later), your saved `/model` choice wins, and it keeps winning on later launches. If the variable is `sonnet` and you run `/model opus`, the next launch starts on Opus.

With `ANTHROPIC_MODEL`, the variable wins at the next launch. If it is `sonnet` and you run `/model opus`, the current session switches, but Claude Code returns to Sonnet the next time you launch with that variable set, whatever you saved. Choose `ANTHROPIC_DEFAULT_MODEL` when saved picks should last.